# A Zoom Cobrowse Session from First Stage to Last

The `zoom-cobrowse-sdk` skill in the partner-built Zoom plugin (GitHub repository anthropics/knowledge-work-plugins) gives the flow of a Zoom Cobrowse SDK session, a shared browsing session between a customer and an agent, as init → start → PIN → connect → end. The timeline below places the skill's method and event names beside the stage that each name suggests.

1. **Init.** The method is `ZoomCobrowseSDK.init()`.
2. **Start.** The method is `session.start()`, and the event is `session_started`.
3. **PIN.** The event is `pincode_updated`.
4. **Connect.** The method is `session.join()`, and the event is `agent_joined`.
5. **End.** The method is `session.end()`, and the event is `session_ended`.

Two further methods in the skill's API reference carry no stage name: `session.on()` and `session.getSessionInfo()`. With them, the list of methods comes to six.

Five of the nine events also fall outside the numbered stages. They are `agent_left`, `session_reconnecting`, `remote_assist_started`, `remote_assist_stopped` and `session_error`. Remote assist is the feature that lets the agent scroll the customer's page. On reconnection, the skill states that a session ends if it is not reconnected within 2 minutes of a page refresh, or after 2 failed attempts.

When something goes wrong along the way, the error code shows the kind of failure. The skill divides the codes into three groups: numbers from 1001 to 1017 are session errors, 2001 is a token error, and 9999 is a service error.